Cogent automates vulnerability fixing by building the end-to-end remediation stack and then embedding Claude as the reasoning layer at each step. Its case study on claude.com says a fix depends on three things going right in sequence: understanding what is actually exploitable, deciding which issues deserve immediate attention, and resolving them. Cogent's platform covers that full chain, which most security teams handle manually.